Claude Fable is the one model family named by all four platforms that list their models for Enterprise Frontier Safeguards (EFS) for customer traffic. Claude Fable 5.2, Claude Fable 5.1 and Claude Fable 5 appear for the Claude API, Amazon Bedrock (bedrock-runtime), Claude Models on Google Cloud (Anthropic managed) and Claude Models on Google Cloud (Google managed). On each, support is in beta on the Messages API. EFS lets eligible customers use these models with their safety data in a bucket held by the company or the customer.